The beta Compliance API on the Claude Platform (platform.claude.com) has a group of review endpoints that share the path prefix `/v1/compliance/review/`. Three resources live under it: review cases at `/v1/compliance/review/cases`, review notices at `/v1/compliance/review/notices`, and review items at `/v1/compliance/review/items/{item_id}`. Cases can be listed, read individually and responded to. Notices, which come from Anthropic, can be listed and read individually. An item is a message that Anthropic flagged for an organization to review, and it is fetched by its ID.